The cash-flow-snapshot skill, part of Anthropic's Small Business plugin, pulls four kinds of data from a connected ledger. From the balance sheet it takes bank and cash balances with their as-of date, which become the opening balance; MYOB holds none. From the accounts receivable (AR) aging report it takes customer name, invoice amount, invoice date, due date and days outstanding. For accounts payable (AP) it takes vendor name, amount due and due date. It also looks for recurring fixed costs such as rent, payroll and subscriptions.